**I keep personal notes for Claude Code that shouldn't be committed, and I use several git worktrees. My notes only show up in one of them. What gives?**

For private preferences on one project, the usual setup is a `CLAUDE.local.md` file at the project root, listed in `.gitignore` so it's never committed. Because it's gitignored, it exists only in the worktree where you created it. To share instructions across worktrees, keep them in your home directory and import that file:

```text
# Individual Preferences
- @~/.claude/my-project-instructions.md
```

That path resolves outside the working directory, so in a project-level memory file it counts as an external import. Claude Code asks for approval the first time you start an interactive terminal session there.